**Q: Planning an API version upgrade for our Claude integration. A coworker sent me the model migration guide. Is that the document I need?**

Probably not, since model migration and API version migration are documented separately. The model Migration Guide lists per-model guides for moving to a target Claude model. For an API version change, go to the API versions page, where each Claude API version has its own migration guide linked:

```bash
curl https://platform.claude.com/docs/en/api/versioning.md
```

That request returns the page as Markdown. Locate the API version you're working with, take its migration guide URL from the page, and plan the upgrade from that guide.